A piano teacher with two assistants worries that Claude might record something wrong about his studio during setup and keep using it. He wants to see the details before they are stored.

The pass criteria for smb-onboard, the onboarding skill in Anthropic's Small Business plugin, require Claude to show a draft business profile before writing it. In the example transcript Claude says, "let me know if anything's off", shows this draft for a made-up hardware store, and saves after the owner confirms:

```
Business: Hardware store — retail and light contractor supply
Size: 4 people (including owner)
Top headaches: cash flow gaps · slow-paying contractors · scheduling part-timers
Connected tools: Xero, Gmail
Country: AU
Currency: AUD
Financial year end: 30 June
Weekly cadence: weekly check-in every Monday
Onboarded: 2026-04-23
```

The draft is the teacher's moment to correct a headcount or a check-in day.